**`--worktree` (`-w`) and worktree isolation in Claude Code**

`--worktree`, with the short form `-w`, starts Claude in an isolated git worktree. Claude Code added the flag in version 2.1.49 (February 19, 2026).

```bash
claude --worktree
```

Subagents gained `isolation: "worktree"` in that same version, for working in a temporary git worktree. Version 2.1.50 (February 20, 2026) then added support for `isolation: worktree` in agent definitions, which allowed agents to run in isolated git worktrees declaratively.